Telemetry from a fleet of delivery drones is summarized by a Rust program that calls Claude. Its author wants a second route for requests that come back refused. He opens `https://github.com/anthropics/anthropic-sdk-rust`, browses the sample programs, finds none on the subject, and wonders whether his checkout is incomplete.

The checkout is fine. This handling of refused requests is called refusal fallback, and Rust is the only Anthropic SDK whose repository has no refusal-fallback or `fallbacks` examples. The Python, TypeScript, Java, Go, Ruby, C# and PHP repositories all include them.

The gap is limited to that topic. Like every Anthropic SDK repository, `anthropic-sdk-rust` ships runnable programs under `examples/`, and those remain the place to get exact Rust syntax for what they cover. The Rust method signatures are listed in the repository's `api.md`.